**I review security for our repositories. Once the Claude Approvals check is required and the policy is enforced, can I assume a human looked at everything that merged?**

No. Requiring and enforcing close the two most obvious gaps: a pull request can merge without human review while the **Claude Approvals** check is optional in GitHub, or while the policy (the repository file that says who has to approve) is in observe mode.

After you fix both, some settings still let changes through unreviewed. Examples include `seats: 0`, `seats: 1` (which the author can fill), a `from` list that admits bots, and files that no rule covers. Check how your policy and your GitHub settings work together before you enforce the policy, since the outcome depends on both.